An operations lead at a logistics company wants to know what calculations Claude ran while a planner was reshaping a shipment workbook in Excel, and whether that code reached out to any website.

His organization already routes Claude for M365 telemetry to its own OpenTelemetry collector, so the answer is in the tool data. When Claude runs code with the code execution tool, the add-in records the code itself as the tool's input and whatever the code prints as the tool's output. Each is kept up to the attribute size cap, the limit on how long one recorded value can be, so a long script or printout may be incomplete. To trace web access, he should check both fields, because an address that the code fetches can show up in the input or in the output. The fetch can also have a tool span of its own.